**Someone left the company, so I removed them from our Claude Team plan. I assumed the unused time gets refunded automatically, but nothing has shown up. Is it delayed?**

Nothing is delayed, because removing a member from a Claude Team plan doesn't produce an immediate credit or refund. What you get back is the seat itself: it becomes available to assign to another member of your team. This holds on both monthly and annual billing. If your plan is annual and a member leaves during the subscription year, you can give that person's seat to a colleague or a new hire. On a monthly plan, a removal in the middle of a billing cycle frees the seat for reassignment in the same way.